**Reformatting what the user sees while keeping the transcript intact**

An application may want to change how the assistant's text is displayed and still leave the transcript unaltered. In the Claude Agent SDK this is done with a hook, a callback tied to an agent event, that fires a single time per completed assistant message with text and works with that message's entire text. The event is called `MessageDisplay`, and only the TypeScript SDK offers it.